Playbook positions, review framework, house style and supervision model are examples of questions that each claude-for-legal plugin keeps for itself. A different group is stored once and must not be asked again if already recorded: practice setting, company name, industry, what-you-sell, size, jurisdictions, regulators, risk appetite and escalation names. Anthropic's law-student `cold-start-interview` skill assigns that second group to the shared company profile, `company-profile.md`.